A request like "Set a reminder for my doctor's appointment. It's a week from Thursday." hides three problems for Claude, as described in the Claude with Amazon Bedrock course. The exact time may be unknown to it even when it knows today's date. Adding time to a date can go wrong, particularly over spans of many days. Nothing built into Claude can schedule the reminder itself. The fix is to build custom tools, meaning functions of your own that Claude can call, with each one handling one of these specific tasks.